A version's `release_notes` field serves as a second test of authorship when you troubleshoot a failed upload in the Claude Platform Plugins API. The first test matches the `api_key_id` in `created_by` against your API key. Add the `release_notes` comparison in two cases: you do not know your key's `api_key_id`, or several runs share the key. Compare the stored value with what you uploaded. For the comparison to identify a build, give every build its own value in that field.